Clicking the "Link your Claude organization" link in an invoicing app's settings fails, because the back-end route that starts the Linked billing approval accepts only `POST`.

The Claude button for Claude Platform OAuth has a form version for routes that need a form submission. Replace the `<a>` element with a submit button inside a form whose action is the route. It holds the same logo and words, and the same styles apply.

```html
<form method="post" action="/claude/billing/link">
  <button type="submit" class="claude-button">
    <!-- the same inline SVG logo -->
    Link your Claude organization
  </button>
</form>
```

Check the app's Content Security Policy as well. If it has a `form-action` directive, which limits where forms may go, add `https://auth.claude.com` to it, because the route redirects there. Claude Platform OAuth is a Beta Service whose endpoints, parameters and behavior can change, and it might not suit production use.